**The `slack_channel` settings level**

`slack_channel` is one of the nested attributes that name where a setting comes from in the `anthropic_beta_claude_tag_slack_workspaces` data source of the Anthropic Terraform provider (public beta). It appears under both `items.sources.enabled` and `items.sources.environment_id`. In each place it holds a single read-only String, `slack_channel_id`, which is the channel's identifier and starts with `slch_`.

```
items.sources.enabled.slack_channel.slack_channel_id
items.sources.environment_id.slack_channel.slack_channel_id
```